The one-shot variant of the Claude API's SDK tool runner (beta) is an alternative to iterating over each assistant message yourself. Most SDKs offer it, though not necessarily all, and its name differs between them. The runner's loop of calling the API, executing tools and returning results ends when Claude stops calling tools. The three spellings are:

```
runner.until_done()
runner.runUntilDone()
RunToCompletion()
```